**Q: Is there a concrete example of a case split vanishing in the math-olympiad skill? The idea sounds abstract to me.**

The math-olympiad skill (anthropics/claude-plugins-official) gives one in step 5b. The goal is to prove f(n) ≤ cn for a constrained function f, with a case split on a prime p dividing f(n). One branch closes by index arguments in (ℤ/p^e)\*. The other branch has the same group structure, but the arithmetic gives no contradiction. The fix is to plug the hypothesis "p | f(n)" back into the governing equation, which implies f(p) = p itself. With that in hand, a Fermat+Dirichlet argument kills both branches in three lines. The skill calls the split a detour, since it was splitting on a variable that takes a known value under the hypothesis.